**Troubleshooting citations in the Claude API (Python)**

These entries cover the citations feature, which lets Claude cite the documents supplied in a request. It is supported on all current Claude models, including `claude-sonnet-5-5`.

**You are unsure whether a plain text document is set up to be cited.** Compare it with this shape. The document goes in as a content block of type `document`, and `citations` is enabled on that same block:

```python
{
    "type": "document",
    "source": {"type": "text", "media_type": "text/plain", "data": body},
    "title": title,
    "citations": {"enabled": True},
}
```

**Some parts of the answer have no citations.** That is expected, because only some text blocks in a response carry them. Handle both cases the way the Claude Cookbook's Citations notebook does:

```python
for content in response.content:
    if content.type == "text":
        if hasattr(content, "citations") and content.citations:
            for citation in content.citations:
                print(citation.cited_text)
```

**The cited passage is longer than the phrase you wanted.** Plain text documents, whether you send one or many, are chunked into sentences automatically. On `claude-sonnet-5-5` and other current models, a single citation may group several sentences, but it will not cover text smaller than one sentence.

**Your citations have no page numbers.** The citation format follows the document type. Plain text documents produce the char location format, PDF documents produce the page location format, and custom content documents produce the content block location format. The `start_page_number` and `end_page_number` fields belong to `page_location` citations, so read them only when `citation.type == "page_location"`.